# The numbers in a Claude Enterprise MCP tunnel Compose stack

Anthropic's reference files for running an MCP tunnel with Docker Compose contain a handful of literal numbers. This sheet says where each one appears and what it is tied to.

| Number | Where it appears | What it is tied to |
| --- | --- | --- |
| `65532` | `user: "65532:65532"` | Owner and group of the `data` folder |
| `0700` | Mode of `data` | Set when the folder is created |
| `35s` | `stop_grace_period` of `mcp-proxy` | Longer than `shutdown_timeout` in the proxy config |
| `70s` | `stop_grace_period` of `tunnel-client` | Longer than `drain_timeout` in the client config |
| `"10m"` | Logging option `max-size` | All three services |
| `"3"` | Logging option `max-file` | All three services |

One command sets the first two on the host:

```bash
sudo install -d -m 0700 -o 65532 -g 65532 data
```

The containers run under those same IDs. `setup` mounts the folder with `./data:/data`, and `--output=dir:/data` sends what it produces there.

The user ID and the log limits come from a shared YAML block, `x-hardening: &hardening`, which `setup`, `mcp-proxy` and `tunnel-client` each merge with `<<: *hardening`. That block also sets `read_only: true`, drops `ALL` capabilities under `cap_drop`, and adds `no-new-privileges:true` under `security_opt`.

The two grace periods apply at shutdown, where the order is fixed. The client declares `depends_on` with `mcp-proxy: {condition: service_started, restart: true}`, so Compose takes the client down first and restarts it whenever it restarts the proxy.

These values belong to a reference deployment. Adjusting the files to meet your organization's security requirements is your job.